On-demand compaction is a beta feature of the Claude API that puts the timing of conversation summarization in the application's hands. When the application decides that a conversation should be condensed, it sends one request that includes the `compaction` parameter. Claude answers that request with a summary of the conversation instead of the usual reply, and the application can then continue from that summary.